**Redeeming a Claude gift subscription at claude.ai/gift/redeem**

The page claude.ai/gift/redeem is where recipients redeem a Claude gift subscription, and redemption takes place on the web. One exception delays it: a recipient who has an active mobile subscription on iOS or Android must wait for that mobile subscription to end before redeeming the gift.